**Building the screenshot loop for Claude computer use: where does scaling go?**

It goes in your application, at two points, and the same applies to the browser use toolset.

1. **Before returning an image.** Resize every screenshot and zoom image to fit the model's limits, then put it in the `tool_result`. The Claude API won't do this for you, and it rejects an oversized `tool_result` image with a validation error.
2. **After Claude returns coordinates.** They refer to the smaller image you sent, so scale them back to the screen's dimensions before acting.

Suppose you shrink a 1920×1080 screenshot to 1456×819 and Claude returns (728, 273). Multiply x by 1920/1456 and y by 1080/819, which gives (960, 360). On a HiDPI display, where screenshot pixels differ from logical coordinates, also divide by the display scale factor.